A landscaping firm's setup wizard shows a spinner until a collection of Claude extensions reports how its last refresh went. For collections tied to a Git repository the spinner resolves. For the one that is not tied to any repository, it spins forever.

The wizard is waiting on `sync_status`, a field of the marketplace object in the Plugins API for Claude Enterprise. It gives the outcome of the most recent synchronization: `success`, `in_progress`, `failed_content`, `failed_transient`, `failed_auth` or `failed_limits`. The value is `null` until a synchronization is first attempted. For a marketplace whose `source` is `manual`, that attempt never occurs, so `null` is permanent.

The fix is to fetch the marketplace with `GET /v1/organizations/plugin_marketplaces/{marketplace_id}` (scope `read:plugins`), check `source` first, and skip the wait for `manual`. Otherwise the wizard can show progress for `in_progress` and display whichever `failed_` value arrives.